Dana runs the help desk for a small software company, and every ticket lands in one inbox. A single catch-all prompt answers refund questions, login trouble and how-to requests in the same generic voice. She wants each message handled the way the right team would handle it.

The pattern that fits is routing, shown in Python in the Claude Cookbook recipe "Basic workflows" (published December 19, 2024). Routing dynamically selects a specialized LLM path based on the characteristics of the input. In the recipe's customer support example, a first LLM call analyzes the ticket's content, explains its reasoning and picks a team: billing, technical, account or product. A second call then answers the ticket with that team's specialized prompt.

Dana should treat the recipe as a model to learn from. It is a sample implementation meant to demonstrate the concept, not production code.